To let members of an Enterprise Admin Console organization reach an MCP server from the Claude for Microsoft 365 add-in without signing in, an admin sets "OAuth" to "None" and adds one or more "Headers" entries, for instance `X-Tenant-ID`. Leaving "Headers" empty leads to OAuth sign-in instead: every member opens the "Connectors" menu and selects "Connect", against an authorization server that has to support dynamic client registration. The same per-member sign-in is chosen directly with the "OAuth" value "Auto-register (dynamic client registration)".